A game studio's login service now hands access tokens to moderation agents. In code review, someone notices that it only checks that the incoming JWT is signed, so a captured copy could be submitted twice.

The JWT is a workload authorization grant, signed by a self-hosted Claude Managed Agents deployment, and an authorization server validates the token itself in five ways on each request:

- The signature is `RS256`, `ES256`, `ES384`, or `ES512`, under the key set that the server trusts for the `iss` claim.
- The `typ` header is `oauth-wag+jwt`.
- The `aud` claim holds the authorization server's own issuer URL.
- The `exp` time hasn't passed.
- The `jti` value is new.

The `jti` check closes the studio's gap, since a resubmitted copy carries a value already seen. Separate checks on the agent's identity, `resource`, and `scope` also apply.